**Q: How is Claude supposed to rank what it finds when it audits an eval with Anthropic's eval-audit-and-sweep skill?**

The skill's `audit.md`, in the cwc-workshops repository, has Claude sort findings into two severity groups and lead with the first. That first group holds problems likely to make the numbers actively misleading: infra errors scored as model failures, "no answer" conflated with "negative answer," ground truth the agent can reach, a non-deterministic judge, and retries folded into latency. The second group holds issues that add noise or limit generality without flipping conclusions, such as a smallish dataset, a missing human baseline, or a saturated item or two.